**After an exception, the next turn lacks your last messages**

Suppose your app catches an API error on a threaded Claude Messages API turn, then moves on and sends only the user's following message. The messages from the failed turn, perhaps an async tool's late result (its delayed outcome), never reach Claude. Resending them is your code's task. The cause is the SDK's thread helper for message threads (beta, `message-threads-2026-08-12`), which drops whatever a call was given if that call fails before a response starts.